**Onyx Security's Claude Compliance API integration**

Onyx Security describes Onyx as a secure AI control plane that gives enterprises observability, security, and governance over AI agents across SaaS, cloud, endpoint, and code. Its integration with the Claude Compliance API, which Anthropic provides for monitoring Claude activity in security tools, extends Onyx's guardrails and audit trail to Claude deployments. Security teams can monitor usage, enforce policies, prevent data exfiltration, and meet compliance requirements without slowing Claude adoption.